**Worked example: certificates for a manually installed MCP tunnel**

Suppose you are testing MCP tunnels on Claude Platform (research preview) locally with Docker Compose and no programmatic access. The Claude Console's tunnel detail page shows the **Domain** `abcd1234.tunnel.anthropic.com`, and the eye icon by **Token** retrieves the token. Export both:

```bash
export TUNNEL_DOMAIN=abcd1234.tunnel.anthropic.com
export TUNNEL_TOKEN='eyJ...'
mkdir -p mcp-tunnel/{data,config}
cd mcp-tunnel
```

Create a self-signed certificate authority (CA) valid for 3650 days. Spelling out the extensions makes it meet the certificate requirements whatever your distribution's `openssl.cnf` contains.

```bash
openssl req -x509 -newkey rsa:2048 -nodes \
  -keyout data/ca.key -out data/ca.crt \
  -days 3650 -subj "/CN=mcp-tunnel-ca" \
  -addext "basicConstraints=critical,CA:TRUE" \
  -addext "keyUsage=critical,keyCertSign,cRLSign" \
  -addext "subjectKeyIdentifier=hash"
```

The server certificate needs `*.<tunnel-domain>` in its Subject Alternative Name, here `*.abcd1234.tunnel.anthropic.com`. An extension file supplies it:

```bash
cat > data/tls.ext <<EOF
subjectAltName = DNS:${TUNNEL_DOMAIN},DNS:*.${TUNNEL_DOMAIN}
authorityKeyIdentifier = keyid,issuer
extendedKeyUsage = serverAuth
EOF

openssl req -newkey rsa:2048 -nodes \
  -keyout data/tls.key -out /tmp/server.csr \
  -subj "/CN=${TUNNEL_DOMAIN}"
openssl x509 -req -in /tmp/server.csr \
  -CA data/ca.crt -CAkey data/ca.key -CAcreateserial \
  -out data/tls.crt -days 90 \
  -extfile data/tls.ext

chmod 644 data/tls.key
```

The CA signs a certificate that lasts 90 days. The command passes `-extfile` so that it runs on OpenSSL 1.1.x, because `-copy_extensions` exists only in OpenSSL 3.0 and later. The closing `chmod` matters because the tunnel's proxy container runs as non-root UID 65532 and reads the key through a bind mount. It cannot open a host-owned file that lacks the world-read bit.